**After switching to Claude Managed Agents, where does the chat history actually live? My old code kept a big `messages` list in memory.**

It lives on the server, inside the session. In a Messages API loop, your code owns that array and passes all of it back on every turn. A Claude Managed Agents session, currently a beta feature, stores the history itself, and your client only sends events to it and receives events from it.

Because a session is a stateful resource, its transcript persists until you delete it. Managed Agents is also not eligible for ZDR (Zero Data Retention), with one exception: self-hosted Managed Agents under Legacy ZDR.